**Exercise: find the flaws in an eval's output**

You are preparing to hill-climb a Claude-powered summarizer, which means improving it round by round against a fixed eval. The `/claude-api hillclimb` flow calls for one trial run to confirm that the eval works and to reveal its output shape (a recent results file can take the place of that run). Your trial on 50 cases shows the following.

- The runner prints "46 of 50 passed".
- Its log shows that 5 of the passes came on a second attempt.
- It stores input and output token counts for final attempts only.
- A separate script calls the model again afterward to save transcripts.

List what must change before the first round.

**Solution**

*Score.* Under strict per-attempt scoring, a pass that needed a retry is a fail, so the baseline is 41 of 50. The app's owner can choose a different rule, but absent that decision the strict figure holds.

*Cost.* The extra attempts must show up in cost accounting. Storing only final attempts absorbs them silently.

*Token counts.* The `usage` kept for each case has to include cache token counts along with input and output counts.

*Transcripts.* The separate script has to go. Its transcripts are fresh samples, not the ones that were graded. A case's transcript and score must come from the same model call.

*Record contents.* The headline total is an aggregate, and an aggregate alone is insufficient. Every run needs to save four items per case: the full transcript, `model`, `usage` and the grade dict.